A small team builds a language-tutoring app on the Claude API and wants to test five ideas for cutting spend. Their script replays a set of sample lessons after every change, and nobody has asked what the replays cost.

Those replays are billed. Any run that exercises the model spends real API money, and that covers the baseline run measuring the starting point as well as the validation pass for each cost lever.

The team has two ways to handle this. They can state the expected cost and get explicit approval before each run, or they can approve one measurement budget that covers all the runs. Knowing the cost also trims the list of ideas: a lever whose savings would not repay the runs and effort needed to validate it does not earn an eval cycle.